**Can I just roll back the change?**

*We edited our system prompt recently, and Claude Opus 5.6 conversations on the Claude API started failing with "bound to a different conversation". If I revert, is everything valid again?*

Partly. Undoing a recent change is a workable option: restore what your code altered, and the thinking blocks from before the edit pass the preserved-thinking prefix check again. That check looks at the content ahead of each block.

The catch is any thinking that Claude produced after the edit, which fails once you revert. Either remove those newer blocks or continue setting `thinking.block_binding.prefix_mismatch_behavior` to `"drop_block"`, which makes the API discard invalid blocks and needs the beta header `anthropic-beta: thinking-binding-controls-2026-08-01`.